**What to do with a small, technically breaking change**

Suppose a pull request to the Anthropic SDK for Rust contains a minor change that is breaking in a technical sense. The contributor is expected to explain its compatibility impact in the PR and not to request a breaking release, because those are rare and a maintainer decides on them. Where users could depend on the behavior being changed, the change is held for a deprecation cycle or the next breaking release, meaning a major version or, below 1.0, a minor one. The anthropic-sdk-rust CLAUDE.md states this policy.